**Turns out our data retention exemption doesn't extend to the Cyber Verification Program. What's the next step with Anthropic?**

Contact your Anthropic account team to discuss your options. That is the route for any organization without an exemption that covers the program, whether it has no exemption or holds one that leaves the program out. An organization with no account team contacts the Anthropic sales team instead, at https://claude.com/contact-sales.

For context when you make contact: a data retention exemption is Anthropic's authorization to use Claude Fable or Claude Mythos models under Legacy ZDR. Without one that covers the Cyber Verification Program, a Legacy ZDR workspace gets no program access, and Amazon Bedrock users can't use the program either.